**The single-model baseline in Claude cost comparisons**

Every proposal to lower Claude API cost by rearranging models has a simple competitor: one model with its effort adjusted. Effort is the setting that exchanges cost for intelligence, and three of Anthropic's findings show why this baseline has to be priced.

The first concerns tiers. A larger model at reduced effort is a real candidate against a smaller one, whatever the per-token price list suggests. On one coding subset, a model charging double the token prices of the tier below matched that tier's default-effort result at `low` effort, for about 7% more per solved task. The ranking can also favor the lower tier: the model beneath Claude Fable 5.1 matched it at a fraction of the cost on a subset that both largely saturate. Only cost per completed task on the application's own traffic settles the order.

The second concerns the advisor pattern, where a cheaper executor runs the loop and consults a frontier model on hard decisions. It pays when the capability gap is wide and the executor does consult. Yet the flagship pairing on Anthropic's coding benchmark landed about where extra effort on the executor would have. Sweeping effort and pricing the stronger model alone precede adding an advisor.

The third concerns the orchestrator pattern, where a frontier model plans and cheaper workers handle the bulk. Its value depends on having many independent pieces, ideally more than one context window holds. When the job is one dependent chain or fits in a single context, the plan, handoff and merge are overhead that a lone model avoids. In each such case measured, the coordinating model by itself at lower effort did better.